**Finding the ID of the session that a routine trigger created**

A script that starts a Claude Code routine (a saved, unattended configuration on Claude Code on the web) over HTTP often needs to record which session it launched. That ID, for example `session_01HJKLMNOPQRSTUVWXYZ`, arrives in `claude_code_session_id`. The same `200 OK` JSON body carries two other strings: `claude_code_session_url`, and `type`, whose value never varies from `routine_fire`. This is the successful reply of the routine fire endpoint:

```http
POST https://api.anthropic.com/v1/claude_code/routines/{routine_id}/fire
```

Because the API is experimental, this shape might change. It is open to claude.ai accounts on Pro, Max, Ultra, Team, or Enterprise that have Claude Code on the web enabled.